A memoir writer has tried asking chatbots for feedback and dislikes what comes back: stiff lists that read like a machine's checklist. She asks a friend whether anyone who builds writing tools has paid attention to how the feedback sounds.

Nathan Baschez has. He founded Lex, an AI-powered writing platform that chose Claude as its primary AI model after experimenting with various large language models. In Anthropic's case study on Lex, he described Claude's output as more natural and human-like.

His exact words were: "Claude is like a sage editor. Its tone and personality give its answers a smarter, more human vibe. It feels less bullet point-y and less robot-generated." This is Baschez's own assessment, and tone was one of the three reasons Lex gave for its choice, along with cost and quality of output.